**Q: I just installed Anthropic's privacy-legal plugin and it wants to interview me. Where do my answers end up, and can I change them later?**

Your answers go into a document titled "Privacy & Data Protection Practice Profile". The cold-start-interview skill of the privacy-legal plugin (the Privacy Counsel Plugin, in the claude-for-legal GitHub repository) holds a template for it, fills it in, and writes the result to this path:

```
~/.claude/plugins/config/claude-for-legal/privacy-legal/CLAUDE.md
```

You have two ways to change it. The file can be edited directly, as a note at the top of the profile says. You can also regenerate it by running the interview again:

```
/privacy-legal:cold-start-interview --redo
```

The plugin's other skills read from this file.